Two numbers describe how web searching in an interactive Claude Code session changed in version 2.1.290. The old behavior was an allowance that ended after 200 WebSearch calls. The new behavior is a budget that refills as time passes, at 100 calls an hour. Anyone who wants a different pace sets it with `CLAUDE_CODE_WEB_SEARCH_REFILLS_PER_HOUR`, where 0 switches it off.

```
CLAUDE_CODE_WEB_SEARCH_REFILLS_PER_HOUR=100
```